Combinatorial sensing, where each pattern acts as a unique "chord", explains how a finite pool of receptors can sense infinite lipids. That question arose only after a search for one steroid's single receptor found binding to multiple receptors at different affinities. The Problem Inversion Strategies reference in Anthropic's Bio-Research plugin judges the outcome more interesting than what was originally sought. It uses this steroid receptor case from lectures as its example of Strategy 3, Answer Seeking Question.